`.claude-plugin/plugin.json` is the manifest of a Claude Code plugin. It holds the plugin's name, version, description and author:

```json
{
  "name": "svg-splitter-review",
  "version": "0.1.0",
  "description": "Reviews the SVG Splitter repo",
  "author": {
    "name": "Lewis Menelaws"
  }
}
```

The manifest is optional. When it is left out, Claude Code still discovers the plugin's components by directory convention.